A compliance counsel at a regional bank learns that a regulator has changed a rule. Her company has dozens of written policies, and she needs to know which of them are now out of step and by how much.

The `/policy-diff` skill is built for that question. It belongs to the regulatory-legal plugin, titled Regulatory Counsel Plugin, in Anthropic's GitHub repository anthropics/claude-for-legal. The skill compares one specific regulatory change against the organization's indexed policy library, which is the list of policies, locations and owners kept in the plugin's configuration. It finds the policies the change touches and describes the gap between "what the reg now requires" and "what the policy says." The plugin treats each output as a draft for attorney review, not a legal conclusion, so she still reviews, verifies and decides.